**Automatic mode detection in Claude Code GitHub Action v1**

Version 1 of the Claude Code GitHub Action works out its mode by itself, with no input needed to select it. That affects anyone migrating a workflow from `anthropics/claude-code-action@beta` to `anthropics/claude-code-action@v1`, since a beta workflow may still set the mode by hand. During the migration, delete that line from the step's `with:` block: the input to drop is `mode`.